**Q: Which fields hold the token numbers in the Claude Admin API usage report?**

Each result from the `usage_report/messages` endpoint of Anthropic's Admin API has three token fields at its top level. `uncached_input_tokens` counts uncached input, `output_tokens` counts output, and `cache_read_input_tokens` counts input read from the cache. Results sit inside the `results` list of each time bucket in `data`. This Python snippet reads all three, defaulting to zero, with `response` as the parsed JSON:

```python
for bucket in response.get("data", []):
    for result in bucket["results"]:
        uncached = result.get("uncached_input_tokens", 0)
        output = result.get("output_tokens", 0)
        cache_reads = result.get("cache_read_input_tokens", 0)
```

Tokens used to create cache entries are reported separately, in the nested `cache_creation` object, so these three fields alone do not cover them.